A startup's technical lead is listing what an agent could do if it went off script inside its sandbox, and he asks whether it could get hold of the credential its worker uses.

The README of the NVIDIA OpenShell demo for Claude Managed Agents, in anthropics/claude-quickstarts, says: "Treat the session token as readable by the agent." The session token is the per-session credential given to the worker, `ant beta:worker run`. It sits in the worker's memory, and the agent's shell, which runs arbitrary bash, runs as the same user.

Two items go on his list. Holding the token, the agent can send its own session any event the token allows, not only tool results. It can also stop its own work item, the queue entry a session gets each time it has something to run.